Output-token spend on the Claude API can exceed what the visible replies suggest. One cause is a model that thinks by default when the request gives no instruction either way; that thinking counts toward output tokens. Whether it happens depends on the model, so it is looked up and never assumed. While estimating spend from an application's code, see whether the requests leave out both `thinking` and `effort`, then find out how that particular Claude model behaves with the two omitted.